**A conversation about one form field and the Claude Compliance API**

Two engineers at a Claude Enterprise organization were pairing on an integration with the Compliance API, whose session endpoints are limited to Claude Enterprise and cover some products in beta.

"I made a test task," Priya said. "In the scheduled task form I attached a repository so that it would have something to work on."

Tomás stopped her there. "Attaching a repository is one of the ways to create a Claude Code cloud scheduled task. Adding a GitHub event trigger or an API trigger does the same. The remote session list, which is where we read cloud sessions, leaves out most runs of that kind of task."

"So it's a poor test?"

"For checking scheduled runs, yes. Cloud runs of Cowork scheduled tasks are the ones the list returns, so test with one of those."

Priya scrolled through an earlier result. "I'm sure I saw a Claude Code run in here."

"That can happen. The list can return a run when it belongs to a project in the new projects experience. It's an exception, and most other runs of those tasks stay out."

She tried another angle. "Could we watch the Activity Feed to learn when someone adds a trigger or changes a task?"

"No. The Activity Feed has no record of a user creating, editing, or deleting a scheduled task. When a task is deleted, the sessions its runs started are deleted too and can't be recovered through the Compliance API, and the feed doesn't record those deletions either."

Priya removed the feed check from the plan.